**When a task drifts somewhere nobody asked for**

Elif runs an online ceramics shop and sends Claude to read packaging reviews on forums she doesn't know. In the side panel she sees it heading toward a page unrelated to her request.

One possible cause is prompt injection, in which instructions hidden in a webpage try to redirect Claude. Any AI agent acting in a browser can be targeted this way, including Claude in Claude Desktop's built-in browser. The safeguards there (approval before first acting on a site in Manual, automated checks before most actions in Auto, and blocks on some high-risk sites) lower the risk without eliminating it.

Elif should stop the task as soon as something looks off. For later work, she begins with sites she trusts and stays close to any task that has real consequences.